To find out who currently belongs to an organization, a client of the Claude Compliance API sends a GET request whose path names the organization and ends in `/users`. The full path is `/v1/compliance/organizations/{org_uuid}/users`, on the host `https://api.anthropic.com`. This operation is named List organization users, and what it reports is the organization's present membership of user accounts.